Removing one specific instance of a recurring Zoom meeting does not call for a separate endpoint, according to the meeting-automation guide shipped with the partner-built Zoom plugin for Claude in anthropics/knowledge-work-plugins. The request is an HTTP DELETE to the URL that also deletes an entire meeting, `https://api.zoom.us/v2/meetings/{meetingId}`, with one addition that identifies the instance. That addition is the query parameter `occurrence_id`, which the guide's `deleteOccurrence` function sets from its `occurrenceId` argument.

```javascript
// Delete specific occurrence of recurring meeting
async function deleteOccurrence(meetingId, occurrenceId) {
  await axios.delete(
    `https://api.zoom.us/v2/meetings/${meetingId}?occurrence_id=${occurrenceId}`,
    { headers: { 'Authorization': `Bearer ${accessToken}` }}
  );
}
```